**Our regression suite is a set of snapshots of what our production Claude model answered last quarter. I've always treated that as the safest gate for approving a model upgrade. Anything wrong with it?**

A migration is the worst case for references that came from a model. Your snapshots are gold answers derived from the incumbent, the model you run today. Scored by similarity to those references, the incumbent looks best by construction, and the successor is penalised for every stylistic difference, whether or not its answer is correct.

There are two ways out. Prefer a rubric or a pairwise judge (one that compares two outputs against each other) over reference similarity. Alternatively, have a human verify a sample of the snapshot references first, before you use them to score the new model.